**I've worked with plenty of C++ SDKs, so I figured the raw data types in the Zoom Video SDK for Linux would sit in `zoom_video_sdk_def.h` with the other definitions. Right?**

Not quite. The Linux API reference in the Zoom plugin of Anthropic's knowledge-work-plugins repository assigns raw data types to a header of their own, `zoom_sdk_raw_data_def.h`. The file you named, `zoom_video_sdk_def.h`, holds structures and enums. A third header, `zoom_video_sdk_platform.h`, holds platform definitions.

```cpp
#include "zoom_video_sdk_def.h"              // Structures, enums
#include "zoom_video_sdk_platform.h"         // Platform definitions
#include "zoom_sdk_raw_data_def.h"           // Raw data types
```

The raw data header also has a different prefix. Its name starts with `zoom_sdk_`, while the structures header and the platform header both start with `zoom_video_sdk_`.